**The file settings are missing from our Inference hooks page, and there was no warning. We moved to a HIPAA-ready Enterprise plan recently. Related?**

Yes. Organizations on a HIPAA-ready Enterprise plan can't use the Inference hooks file settings, such as **Check files** from the file checks beta, and those settings aren't displayed for them. A few other organization types have the same restriction. These organizations also can't turn off **Check prompts and tool calls**, the switch that sends each prompt to the AI security server.

If you had file checks running before the move, you lost them when the organization changed to that plan. The settings page shows no notice about it.